Streamable HTTP is the transport that MCP implementers are directed to adopt in place of an older, Deprecated one. That older Model Context Protocol transport is HTTP+SSE, and SEP-2596 (created 2026-04-17) made it eligible for removal three months after the SEP became Final. Eligibility is not a scheduled deletion: HTTP+SSE leaves the specification only when the Core Maintainers decide so while preparing a release.